**Q: How does my server end a Zoom RTMS stream cleanly?**

Send `STREAM_CLOSE_REQ` over the signaling socket, then wait for `STREAM_CLOSE_RESP`. The `zoom-rtms` skill, found in the partner-built Zoom plugin in the GitHub repository anthropics/knowledge-work-plugins, lists this graceful client-initiated shutdown among the March 2026 protocol changes to Zoom Realtime Media Streams (RTMS). RTMS uses a two-phase design with a signaling WebSocket and a media WebSocket, and the close request goes over the signaling one. The skill's gotchas table notes that graceful close is now explicit, and it says to use this request and response pair when your backend wants to terminate the stream cleanly.